When reviewing which Claude API calls in a codebase fall under the batch processing data terms, a developer has a single path to search for. Those terms are retention of requests and responses for up to 29 days after batch creation, no eligibility for zero data retention (ZDR), and no eligibility for HIPAA. They apply to the endpoint that receives asynchronous groups of Messages requests in the Message Batches API:

```
/v1/messages/batches
```